At a design review for an insurance-quote assistant, the whiteboard has two empty boxes: "who picks up the job" and "who starts the machine." The team wants a fresh self-hosted sandbox for every agent session and needs to decide how much of that code to own.

Those two boxes are what separate the three sandbox-per-session setups in Claude Managed Agents (beta):

| Setup | Claims work | Launches the sandbox |
|---|---|---|
| Helm chart | Anthropic's dispatcher | The dispatcher, as a pod per session on your Kubernetes cluster |
| Spawn script | The `ant` CLI | Your script, on any platform |
| SDK poller | Your code | Your code |

A team with a Kubernetes cluster can leave both jobs to the dispatcher. One that only wants to write the launch step picks the spawn script. The SDK poller puts both steps in the team's hands.